**`STILL`: a test picture for blocked shaders**

`STILL` is the plain, single-rectangle SVG in the `glow` example mod for Claude Code. It serves as a test when a backdrop in the Desktop app's Code tab shows only its `Svg`, because some SVG content, such as a lighting filter or `feTile`, blocks the shader. Replace your `Svg` source with it:

```javascript
const STILL =
  '<svg xmlns="http://www.w3.org/2000/svg"' +
  ' viewBox="0 0 1 1" preserveAspectRatio="none">' +
  '<rect width="1" height="1" fill="#1a3a9c"/>' +
  '</svg>'
```

If the shader now runs, put your own source back without the content that blocked it.